User profiles work with Claude on `bedrock-runtime`, Amazon Bedrock's endpoint for the `InvokeModel` and `Converse` APIs, under two rules. The model you call has to be one that accepts a user profile ID, since support is tied to those models. The ID itself belongs in the request body. Do not send it in a header on this endpoint.